Amara, a technical writer, has been handed an Anthropic API key so that Claude Code can run in her documentation repository's GitHub Actions workflow. She has never stored a key on GitHub and does not know where it goes.

For the Claude Code Base Action (`anthropics/claude-code-base-action`), the key belongs in a repository secret, which keeps it out of the committed files. Amara opens the repository's Settings, goes to "Secrets and variables" and then "Actions", and clicks "New repository secret". She names the secret `ANTHROPIC_API_KEY` and pastes the API key as its value.

Her workflow then reads the secret by that name:

```yaml
anthropic_api_key: ${{ secrets.ANTHROPIC_API_KEY }}
```

The name in the workflow has to match the name she gave the secret, which is why she types `ANTHROPIC_API_KEY` exactly.